Launching a separate app called Claude Science, or entering `claude-science` as a command, was the way into the old Claude Science desktop app, and that app is now closed. Starting from a chat in Claude is different: whether that chat is on web, desktop, or mobile, it leads to the current Claude Science, which is part of Claude.